**Q: Can I push hooks and a status line to everyone's Claude Code from the Enterprise Admin Console, and switch off things like workflows?**

Yes, in the JSON on the **Claude Code** page. `hooks` and `statusLine` accept any value that `managed-settings.json` takes. Both run commands on the developer's computer, require Claude Code 2.1.336 or later, and apply only on a computer that accepts your organization's commands. One such computer is one whose managed settings name your organization in `forceLoginOrgUUID`.

The on/off settings apply when they're `true`: `allowManagedHooksOnly`, `disableAllHooks`, and switches such as `disableWorkflows`, `disableBundledSkills`, `disableSkillShellExecution`, and `disableClaudeAiConnectors`. Claude Code ignores a switch that loosens a limit, such as `disableWorkflows: false`.